Only one project-specific file is mandatory when the coding agent in the riv2025-long-horizon-coding-agent-demo (archived) starts a build: the full specification, `BUILD_PLAN.md`, inside `prompts/{project_name}/`. That folder may also contain `EXAMPLE_TEST.txt`, `DEBUGGING_GUIDE.md` and `system_prompt.txt`, none of which is required. Regardless of the project, the agent also receives a base system prompt, a general debugging guide and UI design guidance, stored in `prompts/` as `system_prompt.txt`, `DEBUGGING_GUIDE.md` and `FRONTEND_AESTHETICS_GUIDE.md`. The script that loads all of these is `claude_code.py`.